Tanay Tandon, Commure's CEO and founder, set out a definition of a finished rebuild in "The Claude Code guide for startups" (August 20, 2026): "A rebuild isn't done when the new path ships. It's done when the old path is gone." He noted that teardown, meaning removal of the old path, always lost the prioritization fight before. His two reasons were that the work is tedious and that it ships no features.